**Who shortens the history of a very long agent run?**

Picture an agent on Claude Managed Agents working through a large repository, exchanging many messages and tool calls in a single session. Eventually the accumulated history gets close to the maximum context. The API responds on its own by condensing that history, which lets the work continue. This behavior comes built into Managed Agents sessions and is named context compaction. It is the API, acting automatically, that performs the condensing.